**Q: Slightly worried here. If I tell the advisor to be brief, won't my executor just call it more often and eat up the savings?**

More calls did occur in Anthropic's testing, yet total cost still fell. The test used the Claude API's advisor tool (beta, type `advisor_20260301`), where an executor model consults a stronger advisor model, with this line in the user message:

```text
(Advisor: please keep your guidance under 80 words. I need a focused starting point, not a comprehensive plan.)
```

The executor consulted the advisor more frequently, but each consult was shorter, and the net effect was lower cost. For the strongest cost-versus-quality tradeoff, combine the line with timing guidance in your system prompt, meaning instructions that tell the executor when to call the advisor.